Status `404` on a second `DELETE` means that the resource is already gone in the Claude Tag API, which is in beta for Claude Enterprise organizations only. Repeating a delete is therefore safe, even though the repeat reports not found. For Bundle credentials, whose IDs start with `apc_`, the status has another cause as well: a credential's ID returns `404` once a person has replaced that credential's secret in claude.ai.